**Is there a separate "continue" event in Claude Managed Agents, different from the one that kicks things off?**

*I expected a start/continue pair.*

There's only one to learn. In Managed Agents (beta), `user.message` gets the agent working and also hands it further work later in the same session. With the Python SDK:

```python
client.beta.sessions.events.send(
    session.id,
    events=[
        {
            "type": "user.message",
            "content": [{"type": "text", "text": "Now add unit tests for the parser"}],
        },
    ],
)
```

One pause is out of its reach. If the session's `session.status_idle` event has a `stop_reason.type` of `budget_reached`, a `user.message` won't resume it, and neither will any other event you send. That session needs its budget raised above the consumed list cost or removed.